**Q: A teammate needs someone to take their on-call shift, and I'm happy to do it. Can I set that up through the Rootly plugin for Claude, and could it change the schedule without checking with me?**

You can set it up with `cover`, which lets you offer to cover someone else's on-call shift. It lists the upcoming shifts on a team or schedule, and then creates an override that places you on the shift that was chosen. `cover` is a write action, since it creates that override, and the override is created only after explicit confirmation. You are therefore not placed on the shift until the change has been confirmed.